**An admin key older than the feature it needs**

For a year, a developer at a drone-survey company has used the same admin credential to script chores in the company's Claude Console organization, the kind used for building with the Claude API. This week the Compliance API was turned on, and he wants to add a panel of recent organization activity to an internal dashboard. He reaches for the old key.

The key's creation date matters here. A **Console Admin API key**, which manages the whole Claude Console organization, can read activity records through the Compliance API if the key was created after the Compliance API was turned on. Those records are the Activity Feed. His year-old key doesn't meet that condition.

He asks an admin, since only admins create Console Admin API keys, to make a new one now, and the dashboard queries the Activity Feed with it.